`agent.updated`, `environment.updated`, `environment.archived`, `memory_store.archived` and the `deployment_run.*` types each have a case in which Claude Managed Agents stays silent. `agent.updated` is skipped when an update creates no new agent version. `environment.updated` is skipped when no field changes. The two `.archived` types are skipped when the environment or memory store was already archived. The `deployment_run.*` events are not emitted for manual deployment runs.